**Q: Is there a Claude Code hook meant for repository setup work, and how do I fire it?**

There is: the `Setup` hook event, added in Claude Code 2.1.10 on January 17, 2026. It was introduced for repository setup and maintenance operations.

You trigger the event from the command line by passing one of three CLI flags:

```bash
claude --init
claude --init-only
claude --maintenance
```

Any of `--init`, `--init-only`, or `--maintenance` can trigger `Setup`. Attach your repository preparation or upkeep steps to that hook event, then launch Claude Code with one of those flags when you want them to run. Versions before 2.1.10 did not have this event, so check `claude --version` if it never fires.